The default scope set of `ant auth login`, the login command of Anthropic's `ant` CLI for the Claude API, leaves out privileged OAuth scopes. One example is `org:admin`, which covers the organization-administration endpoints and has to be requested explicitly. A request alone doesn't secure it. The server looks at the role of the user logging in and grants a privileged scope only when that role really has it.